**Q: Does the 10-minute wait for Enterprise Frontier Safeguards start when I click Save?**

No. On Claude Platform on AWS, the 10 minutes for Enterprise Frontier Safeguards (in beta) start when the first new object appears under `slab/` or `safeguards-data/slab/` in the bucket you selected under **Sealed Safety Data storage**. If that object arrives at 14:05, real traffic can begin at 14:15.

Until then, send the workspace only test requests that contain no sensitive data. Before the bucket selection takes effect, Sealed Safety Data (encrypted prompts, responses and model reasoning) might go to Anthropic-managed storage. When another workspace already writes to that bucket, new objects don't confirm the change, so ask your Anthropic account team before sending real traffic.